Two people on a logistics company's infrastructure team need the same report: the workspaces where a particular federation rule is enabled. Mei wants to check it by hand from her terminal, and Darnell wants a scheduled job to fetch it. Both know the call needs an admin-level token but are unsure where one comes from.

The Claude API's beta List Federation Rule Workspaces endpoint (`GET /v1/organizations/federation_rules/{federation_rule_id}/workspaces`) requires an OAuth access token with the `org:admin` scope, and there are two ways to get one. The first is to log in with that scope from the command line, which Mei does:

```bash
ant auth login --scope org:admin
```

The second is a workload identity federation rule, which Darnell chooses for his job. Neither of them can substitute an Admin API key, because this endpoint does not accept one.